**Q: Since the connection goes through Anthropic's MCP connector, I can skip vetting the remote MCP server itself, can't I?**

You can't skip it. The MCP connector API is how the Claude API reaches a remote MCP server (a deployed server offering services and tools through the MCP protocol), but a third-party server on the other end is not owned, operated or endorsed by Anthropic. That leaves the trust decision with you. Connect Claude only to remote MCP servers you trust, and review each server's security practices and its terms before you connect. The review is per server: if you plan to use three of them, read the practices and terms for all three.